Users of a fact-checking app for Mac want a side panel showing everything that was looked up during a conversation. The developer's workaround is to ask Claude, at the end, to recount its searches in prose. A direct record exists in Claude for Foundation Models, the beta Swift package that connects Claude to Apple's Foundation Models framework on the OS 27 betas.

Server tools are web search, web fetch and code execution, all run on Anthropic's infrastructure. On a `LanguageModelSession`, the property `session.transcript.claudeServerToolActivities` lists every such call in the conversation, each as a `ClaudeServerToolActivity`. The activity's `content` describes the call. For a web search that includes the `query`, and the search results once they arrive.

```swift
for activity in session.transcript.claudeServerToolActivities {
  if case .webSearch(let search) = activity.content {
    print("Searched for \(search.query)")
  }
}
```